**I triggered a deployment by hand this morning, but `last_run_at` in my Terraform data didn't change. Is that expected?**

That is expected, because manual runs do not update it. In the Anthropic Terraform provider's `anthropic_beta_deployments` data source, `items.schedule.cron.last_run_at` is the time that the most recent scheduled run actually started. It stays null until a scheduled run completes, so a deployment that has only been run by hand shows no value. Once set, the value is preserved after the deployment is archived, which means that an archived deployment still reports when its last scheduled run began.